Branching on the cause of a failed Claude request needs a dependable signal, and in TypeScript that signal is the class of the thrown object, not its text. Code like `error.message.includes("invalid")` should never be used for this. Put the request inside `try`, catch the error, and test it with `instanceof` against the typed exception classes that `import Anthropic from "@anthropic-ai/sdk"` makes available.

```typescript
import Anthropic from "@anthropic-ai/sdk";

const client = new Anthropic();
try {
  await client.messages.create({
    model: "claude-opus-5-6",
    max_tokens: 16000,
    messages: [{ role: "user", content: "Ping" }],
  });
} catch (error) {
  if (error instanceof Anthropic.AuthenticationError) console.error("Invalid API key");
  else if (error instanceof Anthropic.APIError) console.error(error.message);
}
```